A research synthesis with 5-8 strong findings is better than one with 20 weak findings, according to a tip that favors the strength of findings over their count. The tip treats the urge to keep adding themes as something Claude should resist. It is one of the guidelines in the synthesize-research skill, which Anthropic provides in its product-management plugin for turning raw user research into structured insights.